Classmethod's Google Apps Script (GAS) automation is one of the clearest efficiency results in Anthropic's customer story about the Japanese cloud integrator. With Claude Code, processing time for GAS tasks fell by 96%, so work that used to take 24 hours was finished in 1 hour. Classmethod commented on the quality as well: "The implementation accuracy is particularly excellent in GAS."